A bike rental company wants its support agent to look up bookings in the company database. The developer's workaround asks the agent to write "LOOKUP:" followed by a booking number, then scans the text for that marker. It breaks whenever the wording shifts.

Custom tools in Claude Managed Agents (beta) replace that marker. A custom tool is an operation that you define: you specify what is available and what it returns, and Claude determines when and how to call it. Anyone who has used user-defined client tools in the Messages API will recognize the arrangement, since the two are analogous.

Execution stays in the rental company's application. Claude does not run a custom tool itself. During a session it emits a structured request, the developer's code performs the booking lookup, and the code returns the result to the session so that Claude can continue the task.